**The smallest tool entry that lets Claude ask for a shell command**

Two keys are all it takes to let `claude-opus-5-6` request shell commands through the Claude API. One key selects the tool version. The other gives the tool's name, which cannot be chosen freely and has to be `bash`. Both keys are mandatory. This Python SDK request includes that entry:

```python
response = client.messages.create(
    model="claude-opus-5-6",
    max_tokens=1024,
    tools=[{"type": "bash_20250124", "name": "bash"}],
    messages=[{"role": "user", "content": "Run the test suite."}],
)
```

The two keys, `type` and `name`, make up the bash tool definition.